**Marketplace source types and relative plugin paths**

A marketplace source is the object that tells Claude Code where to fetch a plugin marketplace's `marketplace.json`. Its type decides whether a relative path plugin source, such as `"source": "./plugins/formatter"`, can work. With the `github`, `git`, `file`, and `directory` types, Claude Code has the marketplace's files, so relative paths resolve. With the `settings` type, relative paths are rejected outright.